An intake coordinator at a health plan is gathering a provider's paperwork and wants to know which documents an automated review expects before she starts it.

The `prior-auth-review-skill` in Anthropic's anthropics/healthcare repository asks for PDF files. Four are required: the prior authorization request form (member info, requested service, provider details), clinical notes or H&P (history and physical examination), diagnostic imaging reports such as CT, MRI or X-ray, and laboratory results. Supporting documents such as PFTs or specialist consults are optional.

The skill then prompts:

```
Enter your choice (A/B): ___
```

With (A), she gives a path to each required document, and the skill checks that the files exist and are readable. With (B), it loads a pre-configured sample case, a CT-guided lung biopsy, from `assets/sample/`.